**Q: If I mark a message as a violation in a Claude Compliance API review verdict, I believe I can skip naming the category. Have I got that right?**

Yes. In the Claude platform's beta Compliance API, `BetaComplianceReviewVerdictParam` is your conclusion on one message of a review case, and its `policy_category` field is optional when the `determination` is `violation`. If you include it, it names the policy category that this message violated, taken from the values that the request's `policy_categories` accepts. With `no_violation`, leave it out. A verdict that includes the category, with a placeholder ID, looks like this:

```json
{
  "determination": "violation",
  "item_id": "<item_id of a transcript>",
  "policy_category": "cyber"
}
```